A high failure count beside a circuit breaker that has never tripped is not a contradiction in Claude Enterprise Inference hooks. The breaker halts enforcement after sustained failures attributable to your AI security server, and network or DNS errors never trip it. Those same errors do enter the 2-minute average of webhook failures. On the settings page, that average is labeled **Failures per minute**, and the time of the last trip, if there was one, is labeled **Circuit breaker tripped**.